A nested subagent in Claude Code, one spawned by another subagent and not by the main conversation, needs no special place for its definition. You define it in the same scopes that hold top-level subagents. Its default model follows the subagent that starts it: a nested subagent that you define runs, by default, on the spawning subagent's model.